**How to start on Claude Platform on AWS with a private offer**

Claude Platform on AWS is an Anthropic-operated platform billed through AWS Marketplace. If your organization has negotiated pricing, the order of the setup steps determines which usage gets the discount.

1. **Get the terms.** Contact your Anthropic account representative for the terms of a private offer.
2. **Check for a Bedrock offer.** If you already hold an Amazon Bedrock private offer, talk to your Anthropic or AWS account representative before getting started, so that your discounts are applied correctly.
3. **Sign up.** Use the Claude Platform on AWS service page in the AWS Console. During sign-up, the AWS Console looks up any private offer tied to your account.
4. **Accept the offer.** The console prompts you to accept it in AWS Marketplace. Do so before sending traffic, because usage incurred ahead of acceptance cannot be discounted retroactively.
5. **Plan for postpaid billing.** There are no prepaid credits to buy. Payment is in arrears only: usage is metered to AWS Marketplace every hour and invoiced monthly.
6. **Watch spending.** Open the Claude Console through the AWS Console for a real-time cost breakdown. AWS Cost Explorer shows aggregated Claude Consumption Units (CCUs), the unit in which this platform invoices.

After acceptance, the discount is visible as a lower count of metered CCUs for the same token usage. The unit price stays at $0.01 USD per CCU whether or not an offer is in place.